During a two-day maintenance window, a developer wants an hourly agent job in Claude Managed Agents (beta) to start no new scheduled sessions and then come back. Archiving the scheduled deployment would be a mistake, because that step cannot be reversed. The developer should also expect that a session launched shortly before the stop keeps going, as only upcoming cron triggers are held back. The operation with these properties is pause: `client.beta.deployments.pause(id)` in the SDK, or `POST /v1/deployments/{deployment_id}/pause` over HTTP.